Startups that get stuck on technical problems while building on Amazon Web Services have a Claude plugin aimed at their situation. The team behind it is the AWS Startups Solution Architecture team, and the stated purpose is to supply technical AWS solutions for those sticking points. In the Claude marketplace the plugin appears under the name AWS Startups Solution Architecture.